The invention-intake skill of Anthropic's ip-legal plugin (claude-for-legal repository) adds two § 101 eligibility checks for biotech and diagnostic inventions. It flags a claim that recites a natural correlation, of the form "if level of X is above Y, patient has Z." It also flags a claim that recites a naturally occurring substance, such as an isolated gene or a natural product, without significant human modification.